Nkechi automates code review in a build pipeline. Her script launches Claude Code with `--strict-mcp-config` and supplies helper definitions on the command line with `--agents`. She is surprised that an MCP server written into one of those definitions still connects, and a colleague asks whether company policy can be sidestepped the same way.

The two kinds of restriction differ. `--strict-mcp-config` doesn't filter MCP servers passed inline through `--agents` or through the SDK `agents` option, because Claude Code treats those as explicit caller input: the script itself asked for them. If Nkechi doesn't want that server, she should take it out of the definition she passes.

Managed settings have no such gap. Restrictions set there apply to every subagent regardless of how it is defined, whether it comes from a file, from `--agents`, or from the SDK option.